**Q: Our account managers usually know a customer by company name or email address. I assumed the Chargebee plugin for Claude has no tools for looking customers up that way. Am I right?**

No. The Chargebee plugin's listing in the Claude marketplace includes a tool named for fetching customers via email and another named for fetching them via company. They belong to a group of four customer lookup tools:

- `customer_lookup-retrieve_customer_tool`
- `customer_lookup-fetch_customers_via_email_tool`
- `customer_lookup-fetch_customers_via_company_tool`
- `customer_lookup-list_customers_tool`

Going by their names, the first tool retrieves a customer and the last one lists customers. All four share the `customer_lookup-` prefix, and customer data is one of the live Chargebee data types that the plugin connects to Claude.